**List Files endpoint of the Claude API**

List Files is the Claude API endpoint at `GET /v1/files`. A call to it returns metadata about files. The response body has two top-level fields: `data`, an array of FileMetadata objects in which each object describes one file, and `next_page`, an opaque cursor used to request the following page of results. A FileMetadata object carries details such as the file's ID, its original filename, its MIME type and its size in bytes.

```bash
curl https://api.anthropic.com/v1/files \
    -H 'anthropic-version: 2026-10-21' \
    -H "Authorization: Bearer $ANTHROPIC_API_KEY"
```